**`uuid` and the three places it reappears**

`uuid`, on each List organizations record in the Claude Compliance API, is the canonical identifier for later lookups. The identical bare value turns up under three other names:

| Name | Location |
| --- | --- |
| `{org_uuid}` | Path parameter on per-organization endpoints |
| `organization_uuid` | Activity Feed, chat, project, and session records |
| `organization_id` | Effective organization settings response |